**Q: I want to repeat an instruction to Claude on every iteration of a tool loop. What's the way to do it that keeps prompt caching working?**

Only append, and never remove. With the Claude API beta `mid-conversation-system-clear-at-2026-08-21`, on models and platforms that support mid-conversation system messages, add a new copy after each message carrying `tool_result` blocks and leave the older copies where they are:

```json
{"role": "system", "content": "Stay within the requested scope.", "clear_at": "next_user_message"}
```

If you aren't using the beta, put the reminder in a `text` block following the `tool_result` blocks inside the same user message, and keep earlier copies there too.

Claude Sonnet 5.5 is the exception: it can ignore either form when sent after every tool result, so don't use that pattern there.